Every fifteen minutes, a scheduled job at a public library's book-recommendation service requests a new identity token and saves it to a file. For most of each interval the saved token has already expired.

The schedule is too slow for SPIRE, the open-source reference implementation of the SPIFFE workload identity standard. Its signed identity tokens, called JWT-SVIDs, last 5 minutes by default. A workload that federates with the Claude API through Workload Identity Federation therefore needs continuous rotation.

spiffe-helper is the utility for that job, and it replaces the scheduled script. It connects to the SPIRE Agent socket, fetches a JWT-SVID for the configured audience, writes it to a file, and refetches it before it expires. For the Claude API the audience is always `https://api.anthropic.com`. The helper runs in daemon mode by default, as a sidecar container in Kubernetes or a system service on VMs and bare metal.